The style guide kept by a newsletter-editing agent lost three paragraphs in an over-eager rewrite. Its developer has found the earlier snapshot's ID in the history and now needs the exact wording it held.

That snapshot is a memory version: Claude Managed Agents (beta) records one, with a `memver_...` ID, for each mutation of a text document in a memory store. GetMemoryVersion fetches a single version. The response has the same fields as an entry from ListMemoryVersions, plus the version's full `content`.

```http
GET /v1/memory_stores/{memory_store_id}/memory_versions/{version_id}
x-api-key: <key>
anthropic-version: 2026-10-21
anthropic-beta: agent-memory-2026-07-22
```

With the old text in hand, the developer can write it back through UpdateMemory, `POST /v1/memory_stores/{memory_store_id}/memories/{memory_id}`, which changes a memory's `content`, `path` or both. Use only the `agent-memory-2026-07-22` beta header on these calls, since pairing it with `managed-agents-2026-04-01` returns a 400.